Before connecting a scheduling agent to her studio's email and booking database, a freelance developer wants a checklist for the moment when the agent starts acting on real systems.

She finds it in Phase 5 of the agent implementation workflow in Anthropic's Zero Trust for AI Agents guide, which covers securing tool access. The guide calls tool access one of the highest-risk surfaces in agentic deployments, because when tool capabilities lack proper controls a single compromised agent can cause widespread damage. The phase lists five controls. Tool allow-listing restricts the agent to approved tools. Capability restrictions limit what those tools can do. Parameter validation checks tool call arguments before execution. Sandbox execution contains tools that behave unexpectedly. Approval escalation pauses high-risk tool invocations for human review.